**Q: Zapier action names seem like they'd be predictable, but I've heard Claude is told to look them up before every single run anyway. True?**

That's right. In Anthropic's Small Business plugin, the build-connector skill's Zapier reference says to call `inspect_zapier_actions` before every execute call, meaning before each `execute_zapier_read_action` or `execute_zapier_write_action`. This tool on Zapier's MCP server inspects the currently enabled apps and actions and resolves the exact schema before execution. The reference also says never to guess action names, because they aren't intuitive and guessed names will fail.